**Q: My coworker and I are both on our company's Claude Team plan, but she can do things in the account that I can't. Why would that be?**

The two of you most likely hold different roles. In a Claude Team or Enterprise plan account, what each person can see and do is dictated by their role, and there are four built-in ones: User, Admin, Owner and Primary Owner. Each comes provisioned with its own set of permissions. All four can create and modify chats and use projects. Beyond that they diverge: an Admin can invite new members where a User cannot, an Owner can pay invoices where an Admin cannot, and only the Primary Owner can request data exports.